**Q: I'm new to BigQuery and just want to know how big a table is and how it's partitioned. I listed the tables in my dataset, but that seems pretty thin. Where do the details live?**

Listing a dataset's tables returns only lightweight summaries, so fetch the individual table instead:

```
GET /projects/{p}/datasets/{d}/tables/{t}
```

Here `{p}`, `{d}` and `{t}` stand for the project, dataset and table. According to the BigQuery REST reference in the bigquery plugin of `anthropics/claude-tag-plugins`, this call returns full metadata: `schema`, `numRows`, `numBytes`, `timePartitioning`, `rangePartitioning`, `clustering`, `type`, `view.query`, `materializedView.query` and `externalDataConfiguration`. For your question, look at `numRows` and `numBytes` for size, and at `timePartitioning` and `rangePartitioning` for partitioning. If the full response is more than you need, the `selectedFields` parameter trims it.